# Pre-release checklist for a recurring XML report built on the Claude API

Run through these items before scheduling a prompt that must yield the same report layout every day.

1. **The prompt starts with a role and a task.** A sales example opens with "You're an insightful Sales Intelligence AI. Generate today's sales report." The template comes after that.

2. **The template nests its sections.** A skeleton shows the hierarchy, for instance `<summary>`, `<top_products>`, `<regional_performance>` and `<action_items>` inside `<report>`.

3. **Each field holds a sample value that displays its format.** Money appears as `$0.00`, a count as `0` and growth as `0.0%`.

4. **Repeating elements are followed by `...`.** This fragment satisfies items 3 and 4:

```text
<regional_performance>
    <region>
        <name>Region Name</name>
        <revenue>$0.00</revenue>
        <growth>0.0%</growth>
    </region>
    ...
</regional_performance>
```

5. **Any prefill matches the target model.** A prefill is text that the developer supplies as the start of the `Assistant` turn. It is unsupported on Claude 4.6 and later models and on Claude Mythos Preview. For those models, move the formatting rules into the system prompt, or adopt structured outputs (the feature for JSON that follows a schema) where the model supports it.

6. **The remaining techniques have been considered.** Items 2 through 4 specify an exact format, and item 5 covers prefilling. Two more prompting techniques improve consistency: constraining the output with examples of what you want, and grounding answers in retrieval.